**Cloud tasks, Desktop tasks and `/loop`: Claude Code's three scheduling options**

Cloud tasks, Desktop tasks and `/loop` are the three ways Claude Code schedules recurring or one-off work, and each of them lets you customize the schedule. Cloud tasks are meant for work that should run reliably without your machine. Desktop tasks fit jobs that need access to local files and tools. `/loop`, a command that repeats a prompt in an open session, fits quick polling while that session is under way.